Compiler errors appear across a C# trip-expense bot after a package update, on every line that reads a response block's kind as text. The bot calls the Claude API through the `Anthropic` package, now at v13.

In v12, `Type` on a union class such as `ContentBlock` or `RawMessageStreamEvent` was a `JsonElement`. In v13 it is an `ApiEnum<string, T>`, where `T` is a new enum with one member per variant, for example `ContentBlockType`.

```csharp
// v12
if (block.Type.GetString() == "tool_use") { }

// v13
if (block.Type.Value() == ContentBlockType.ToolUse) { }
```

For logging, `block.Type.Raw()` returns the string, even one for which this SDK version has no enum member. Unions distinguished by `Name` or `Command`, such as `BetaMemoryTool20250818Command.Command`, change the same way. Variant classes are the exception: `TextBlock.Type` remains a `JsonElement`, so code reading it stays as it is.